**`usage` and `total_cost_usd` on error results**

`usage` and `total_cost_usd` appear on both success and error result messages in the Claude Agent SDK. A conversation that fails midway has already consumed tokens, so results with an error `subtype` belong in cost tracking alongside `success` results. Some error results report less in `usage` than the call spent, and `total_cost_usd` is a client-side estimate. The Python SDK types both fields as optional, which calls for a `None` check:

```python
async for message in query(prompt="Summarize this project"):
    if isinstance(message, ResultMessage):
        if message.total_cost_usd is not None:
            print(message.total_cost_usd)
        if message.usage is not None:
            print(message.usage)
```